Snowed in at a relative's house, the admin of a library-catalog search tool finds the Claude Console refusing the household's network. No other admin is reachable. Months ago she selected **Allow admins to access this settings page from any IP address**, and that choice lets her repair things herself.

Under IP allowlisting (beta), which limits an organization to listed IP ranges, she clicks **Open IP allowlist** or goes straight to the Security page. There, **Add it** puts her current address on the list. Turning the allowlist off is the alternative. Both fixes require **Save** and a confirmation, and access can take up to 15 minutes to return.

Without the checkbox, the settings page stays out of reach from a blocked address. In Claude Enterprise, only an owner or primary owner can do this, and the checkbox is **Allow owners to access this settings page from any IP address**.